A report of findings with specific fixes is what an @Claude user gets from checking the current session with the `debug-plugins` skill, the in-container diagnostic for plugin and skill loading. The claude-tag-troubleshoot plugin exposes this check through one command, whose short form is:

```
/debug-plugins
```

Written out in full, with the plugin name as a prefix, the same command is `/claude-tag-troubleshoot:debug-plugins`.